Fictional incident threads serve as test fixtures in the On-Call Kit, Anthropic's unmaintained reference implementation for putting Claude in a team's incident channel. They live in the directory `test-fixtures/corpus/threads/` of the anthropics/oncall-kit repository. One such thread is an invented continuous integration (CI) on-call conversation dated 2026-05-04, whose title carries the explicit label "FICTIONAL — test fixture". That thread is the file `INC-2001.md`.